**Q: Users keep clicking "Always allow" on MCP tools. As the admin of a third-party Claude Desktop deployment, can I remove the permanent option without forcing out approvals altogether?**

Yes, through `mcpPersistentAlwaysAllowEnabled`. Claude Desktop v1.24012.9 (2026-07-24) added this managed configuration key for third-party (3P) deployments. It lets admins disable the persistent "Always allow" approvals for MCP (Model Context Protocol) tools. Session-scoped approvals stay available, so a user can still approve a tool for the session they are working in. Only the persistent form of approval is what the key turns off.